`browserExternalPageTools` is a managed setting for Claude Desktop. With the value `"disabled"`, Claude can't use tools to read or act on external pages in the Browser pane. Users remain free to visit external sites themselves, and local dev server previews in the Code tab are unaffected. The effect is wider in Cowork and chat, where Claude loses its tools on pages in the built-in browser, localhost pages included.

```json
{ "browserExternalPageTools": "disabled" }
```